When the invoicing service behind Ingrid's MCP server refuses a request, her tools report only a bare status number, which tells nobody what to do next. She also wants her own code to handle a missing record differently from a rejected key.

The mcp-builder skill's Node/TypeScript guide for MCP SDK v2 maps upstream HTTP statuses and timeouts to messages that say how to recover. In its complete example, a function named `httpErrorMessage` does the mapping and yields text such as "Rate limit exceeded. Wait a minute before making more requests." The upstream helper throws on any unsuccessful response:

```typescript
if (!response.ok) throw new ApiError(response.status);
```

`ApiError` takes its message from `httpErrorMessage` and also keeps the HTTP status. A caller can therefore treat a 404 differently from a 401 or a 429, which covers Ingrid's second need.